Pre-built Agent Skills come from Anthropic and cover four file types: PowerPoint, Excel, Word and PDF. Custom Skills come from you: you write them and upload them to your workspace on Claude Platform. Both are Agent Skills, which are reusable packages of instructions, metadata and optional scripts that Claude uses automatically when they are relevant to a task.